**Why did Claude Code stop and quote a price?**

You typed a `claude-api` skill command in Claude Code, and before sending anything it stated a cost and asked for approval. That pause is documented behavior for one subcommand:

```text
/claude-api preserved-thinking-migration
```

**What the skill always does.** The skill accepts subcommands, such as `/claude-api managed-agents-onboard` or `/claude-api migrate this code base to the latest Claude Opus model and re-tune effort`, and it accepts plain wording, such as "Build a streaming chat UI with the Claude API in TypeScript". Whichever form you choose, it loads language-specific documentation and guides Claude using current API patterns and best practices.

**What this subcommand adds.** Preserved thinking keeps a `thinking` block valid only while the `system` prompt, `tools`, and preceding messages remain the same. To check your code against that rule, the skill sends traffic of two kinds:

- **Three test requests.** They belong to Scope, the first of five steps. The skill checks whether your integration is affected, then uses these requests to confirm that the API reports an intentional edit.
- **Session replays.** These resend captured conversations of your own. Each one asks for only a few output tokens, and `tool_choice` is set to `none`, which means none of your tools execute.

**What you are approving.** Both kinds are real Messages API requests, and both are billed at the normal rates of the model. A small output size does not make a replay free. Read the stated cost, then decide whether to let the skill send them.